A developer running a virtual trivia night wants each contestant's picture to appear when they switch their camera on and disappear when they switch it off.

With the Zoom Video SDK for web, the event to handle is `peer-video-state-change`. The Video SDK troubleshooting guide in the partner-built Zoom plugin for Claude (anthropics/knowledge-work-plugins) gives this pattern:

```javascript
client.on('peer-video-state-change', async (payload) => {
  if (payload.action === 'Start') {
    const element = await stream.attachVideo(payload.userId, VideoQuality.Video_360P);
    container.appendChild(element);
  } else {
    await stream.detachVideo(payload.userId);
  }
});
```

When `payload.action` equals `'Start'`, the handler attaches that participant's video and appends the returned element to the page. For any other action, it calls `stream.detachVideo(payload.userId)`. The guide names not listening to this event as one cause of video that fails to display.